**Function arguments that miss a required field**

A salon-booking assistant lets the model call a function to reserve an appointment. During a Claude trial through an official OpenAI SDK, one call arrived without the stylist field, although the function definition set `strict`. The developer began writing patch-up code to repair the arguments.

The cause lies in the OpenAI SDK compatibility layer for the Claude API: it ignores the `strict` parameter for function calling. The JSON that Claude produces for a tool call is therefore not guaranteed to follow the supplied schema, whatever `strict` says.

When arguments must match the schema, the right tool is the native Claude API with structured outputs, which provides schema enforcement. The booking team can keep using the compatibility layer to judge the assistant's conversation quality, but it should not count on `strict` there.